Subscribers to a hiking club's trail newsletter say the write-ups have turned jerky: "The path climbs. Rocks are loose. Bring poles." The generator's prompt, written for an earlier model, includes the rule "Never exceed eight words per sentence."

The generator now runs on Claude Fable 5.2, which follows style rules closely. A hard limit on sentence length can therefore make its prose choppy, and the effect can appear with no code change beyond the model ID.

The place to look is the prompt rather than the request parameters. The developer should find the strict maximum and decide whether the newsletter really needs it, since Claude Fable 5.2 can be expected to follow it closely. Anthropic's Prompting Claude Fable 5.2 guide addresses such leftovers under "Review prompts and harnesses designed for earlier models."